After pausing an agent on a self-hosted Claude Managed Agents server, confirm that `status.type` has reached `paused` and see which sessions the agent has, archived ones included. Only administrators see every session. In Python, repeat the beta calls `agents.retrieve` and `sessions.list`, using your agent's ID:

```python
client = Anthropic()
agent_id = "agent_local_011CYm1BLqPXpQRk5khsSXrs"

agent = client.beta.agents.retrieve(agent_id)
print(agent.to_dict().get("status"))

for session in client.beta.sessions.list(agent_id=agent.id, include_archived=True):
    print(session.id, session.environment_id, session.status)
```